The attorney brief in the `/written-consent` skill (corporate-legal plugin, Anthropic's claude-for-legal repository) is a summary that a non-lawyer user brings to an attorney. Under what could go wrong, it lists four risks: an invalid consent, breach of fiduciary duty, a signature defect, and a conflict not properly handled. Under what to ask the attorney, it suggests three questions: whether a written consent is the right vehicle, whether recitals are missing, and whether the charter or bylaws permit consent for this action.